The `/onboarding` skill in Anthropic's HR plugin (`human-resources`, in the GitHub repository anthropics/knowledge-work-plugins) includes tips on shaping a new hire's plan. One is to customize for the role, because "An engineer's onboarding looks different from a designer's." Another is not to overload Day 1, which the skill explains in two sentences: "Focus on setup and relationships. Deep work starts Week 2."